Home cooks using a sourdough-coaching app ask Claude a question, go knead or wait for the dough, and return half an hour later. By then the stored copy of the long conversation has expired, so the developer has considered sending dummy messages every few minutes to keep it alive.

Claude prompt caching has a longer option. The default cache lifetime is 5 minutes, and when that is too short, a 1-hour duration is available at additional cost on every platform that supports prompt caching. Add `ttl` to the `cache_control` definition in the Messages API request:

```json
"cache_control": {
  "type": "ephemeral",
  "ttl": "1h"
}
```

This fits prompts used less often than every 5 minutes but more often than hourly, like the baker's chat. A prompt sent more often than every 5 minutes should stay on the 5-minute cache, which keeps refreshing at no additional charge.